Situations in which a student absolutely will not use AI are that student's "red lines." Naming them is one of five prompts about values and boundaries. The other four concern where AI support feels appropriate and beneficial, the student's core values around learning, integrity and achievement, the kind of professional they want to become, and how they want their AI use to be perceived by others. All five appear in Foundation Building, an exercise step in Claude Academy's AI Fluency for Students course.